**Timeline of One Recording in the Zoom Plugin's Recording Download Pipeline**

The partner-built Zoom plugin in anthropics/knowledge-work-plugins contains a Recording Download Pipeline guide. Its code samples cover these stages in a recording's life.

**When the recording finishes.** Zoom sends a `recording.completed` event to `/webhook`. The queued handler pulls `uuid`, `recording_files` and `topic` out of `payload.object`, creates a separate job for every file, and answers with status 200.

**When a job is picked up.** Jobs wait in `recording-uploads`, a Bull queue stored in Redis at `process.env.REDIS_URL` or a fallback address. The handler registered with `recordingQueue.process` reads `file`, `meetingUuid` and `topic` from `job.data` and calls `downloadWithRetry`, the retrying wrapper around the S3 upload.

**When the file is archived.** The `markAsArchived` function tracks the copy in a database:

```javascript
async function markAsArchived(meetingUuid, s3Path) {
  await db.recordings.upsert({
    meeting_uuid: meetingUuid,
    s3_path: s3Path,
    archived_at: new Date(),
    deleted_from_zoom: false
  });
}
```

**More than 7 days after archiving.** A run of `cleanupOldRecordings` finds records older than that cutoff whose `deleted_from_zoom` flag is still `false`, and loops over them:

```javascript
for (const recording of archivedRecordings) {
  await deleteZoomRecording(recording.meeting_uuid);
  await db.recordings.update(
    { deleted_from_zoom: true },
    { where: { meeting_uuid: recording.meeting_uuid }}
  );
}
```

**For 30 days after removal.** The example's `deleteZoomRecording` sends `action: 'trash'`, and the guide states that trashed recordings can be recovered for 30 days. Sending `action: 'delete'` would have removed them permanently.